# Decision guide: tools and interface code in the assistant-ui × Claude Managed Agents quickstart

This quickstart is a Next.js chat app whose analyst agent runs in Managed Agents sessions. It has an approval gate, where the user allows or denies a tool call inline. The choices below follow the project's CLAUDE.md.

**If you want to connect the analyst to an MCP server,** add an `mcp_servers` entry together with an `mcp_toolset`. No new approval interface is needed, because MCP tools default to `always_ask` and so light up the same gate.

**If you want the user to pick an answer for the agent,** build the `ask_user` human tool. It is a custom tool with a card that renders buttons. The click becomes the answer, sent as `user.custom_tool_result` by way of assistant-ui's `addResult`. This differs from `show_chart`, which auto-answers.

**If you are writing interface code for the quickstart,** such as that card, put it in `components/tool-uis/` or `app/`, the two places meant for the project's own UI.

**If a change seems to belong in `components/assistant-ui/`, `components/ui/`, `hooks/` or `lib/utils.ts`,** do not edit by hand. These are copy-in components that assistant-ui adds through `npx assistant-ui add ...`, and the convention is to regenerate them. Note also that `npm run lint`, which runs eslint, ignores the copy-in `components/` on purpose.